A warehouse-robotics vendor wants warnings about risky agent sessions delivered by email. Its developer pointed the self-hosted Claude Managed Agents server at the address that the office scanner uses for outgoing mail, reasoning that it already works. No message arrives, and `check-mail` prints text containing `the server does not offer the upgrade`.

The upgrade in question is STARTTLS, the step in which a mail connection switches to encryption after it opens. The mail server at the configured host and port doesn't offer it. The developer needs a mail server or a port that does offer STARTTLS, which means changing `mail.host`, `mail.port`, or both. Port 465 is not a way around this, since it triggers a separate error whose fix is port `587`. After the change, he restarts the server.